Teachers request a syllabus, a rubric and a worksheet, and Claude Opus 5.6 issues three save calls in one turn. In the course-pack builder's Python loop, a single bad call raised an exception and the other two files were lost.

A manual tool loop on the Claude API rejects calls one at a time. A `tool_use` block with invalid input or a path outside the project root gets an error `tool_result`, and iteration moves on:

```python
tool_results = []
for block in tool_uses:
    problem = check(block.input)  # app's type and path checks
    if problem:
        tool_results.append({"type": "tool_result", "tool_use_id": block.id,
                             "is_error": True, "content": problem})
        continue
    tool_results.append({"type": "tool_result", "tool_use_id": block.id,
                         "content": run_tool(block.name, block.input)})
messages.append({"role": "assistant", "content": response.content})
messages.append({"role": "user", "content": tool_results})
```

`check` and `run_tool` are app code. The assistant turn goes in first, followed by one user message carrying every result.